About 5,000-15,000 lines and roughly 500KB-2MB: that is the expected scale of a finished protocol from Anthropic's clinical-trial-protocol skill, which is part of the healthcare plugin in the anthropics/healthcare GitHub repository. All 12 sections should be present in a document of that size. The file these ranges describe is `waypoints/protocol_complete.md`, the markdown output of the skill's Step 5 concatenation.